Hana wrote her own slimmed-down Dockerfile for Claude apps gateway on AWS. The new image exits at boot with a Postgres TLS certificate verification error.

Her connection string sets `sslmode=verify-full`, but the image doesn't trust the Amazon RDS certificate authority (CA) bundle. That happens in one of two ways: the bundle was never copied into the image, or the `NODE_EXTRA_CA_CERTS` environment variable doesn't point at it.

The fix belongs in the image build. Hana adds two Dockerfile lines, one that copies the RDS CA bundle in and one that sets `NODE_EXTRA_CA_CERTS` to it. Then she rebuilds the image, pushes it under a new tag, and redeploys the service. A connection timeout at boot is a different problem, caused by security groups or VPC placement.